**Telling a resumed session from a new one**

To check whether a hosted agent continued a conversation or started over, compare the SDK's identifier across turns. The Docker deployment in "Hosting your agent", a Claude Cookbook notebook published May 22, 2026, received requests at `/sessions/demo-1/messages` both before and after its container restarted. The caller always used the name `demo-1`, and each run's result event named the same underlying Python Claude Agent SDK session, which confirmed that the server had resumed it. The field that carried this unchanged identifier was `session_id`.